**Questions and answers: who builds and uses agents at Ramp**

These answers come from Ramp CTO Rahul Sengottuvelu's Office Hours conversation with Boris Cherny, creator of Claude Code at Anthropic.

*How widely does Ramp use agents?*
Sengottuvelu said they had been implemented at pretty much every part of the business, with the engineering lifecycle as the main area. Ramp tried to build systems along that whole stack: idea generation, locating bugs, alerts about problems in logs and systems, writing and reviewing code, and sometimes watching deployed code in production. Security was another lens, aimed at finding bugs and other issues.

*What makes engineers feel empowered to find and break bottlenecks?*
He credited much of it to the culture the company has built, one of experimentation, in which building something that did not pan out is okay.

*Does Ramp cap token use or prescribe tools?*
By his account, all engineers have had free access to all the tools. Ramp does not really like to impose a token budget or a tool budget, or to tell people to use one thing over another. He said it generally becomes a lot easier to speak the same language.

*What part does the security team play?*
It built the infrastructure that enforces agent access, he said. The team helped set up network access policies and obtain the keys, and it regularly uses the agents too.

*How do individual teams contribute to code review?*
Ramp has its own code review bot, which runs on Inspect, Ramp's background agents API, and draws on memories of things the company especially wants checked. Certain teams write skill files that look for particular things, recording knowledge they built up over the years.